**Four values and one disclosure**

After the authorization server has been configured, the operator of the self-hosted Claude Managed Agents deployment still has to receive its details. Scope names, the token endpoint, the issuer URL in exact form, and a client ID if one exists all pass from the server's administrator to the operator. One statement travels with them: whether something like an admin API, on those ports or the MCP server's, trusts the deployment's network. This handover is the seventh and final step of trusting the deployment for workload authorization grants, the signed JWTs it trades for tokens.